Does bringing tool execution in-house mean operating the agent loop as well? In Claude Managed Agents (beta) it does not, because the loop stays with Anthropic. Your infrastructure supplies a container and a worker that polls outbound, and through that worker the agent's `bash` commands, file operations and code are executed. An environment arranged this way has the config type `self_hosted`.